A landscape architect is thinking about buying a bond and a few shares through Public, and she wants prices and background before deciding. Her question is whether Claude can be given market information and not only a view of what she already owns. The Public Holdings connector for Claude names market data in its tagline, and several of its tools concern instruments, meaning tradable assets such as a stock or a bond. Those tools include `get_all_instruments` and `get_instrument` for the instruments themselves, `get_quotes` and `get_price_history` on the pricing side, and `get_bond_details` for bonds. They match one of the connector's stated uses, researching assets from inside Claude, which extends across equities, options, bonds and crypto.